Months into a project, Dmitri, the lone developer at a nonprofit, decides to manage his setup as code. His agent already exists on Amazon Bedrock, and he would like to bring it under Terraform without building a new one.

The Anthropic Terraform provider, currently in public beta, supports this through import. An existing Managed Agents agent on Amazon Bedrock can be imported into the `anthropic_beta_bedrock_agent` resource using the `terraform import` command. The command takes the resource address followed by the agent's ID:

```shell
terraform import anthropic_beta_bedrock_agent.example_beta_bedrock_agent '<agent_id>'
```

In this example, `anthropic_beta_bedrock_agent` is the resource type and `example_beta_bedrock_agent` is the name given to the resource. Dmitri swaps in the name he chose for his own resource and replaces `<agent_id>` with the ID of his existing agent.